Research preview tunnels follow their own path when a Claude Enterprise MCP tunnel token leaks, and identifying one is the first case to check. Three signs on the tunnel's page point there: a **Beta** badge, a **Beta token**, or the absence of a **Connect tokens** section. Any one of them means starting at "Respond for a research preview tunnel". The question of a wider compromise comes second in the order of checks.